**The `ui.key` mod event**

`ui.key` is an event for mods, the plugin code that extends Claude Code, and it works in the terminal. A hook that names the event can pass on or take a key pressed at the prompt, in a pane or above the prompt, or swap the key for an editing or moving action. Claude Code 2.1.333 added it on November 30, 2026.